# A name on create, a path on remove: worktree hooks (TypeScript Agent SDK)

Handling both worktree events in one function means reading a different field for each in the TypeScript Agent SDK. Creation supplies the string `name`, and removal supplies the string `worktree_path`. Branching on `hook_event_name` picks the right one: `"WorktreeCreate"` marks a `WorktreeCreateHookInput`, and `"WorktreeRemove"` marks a `WorktreeRemoveHookInput`.

```typescript
function worktreeLabel(
  input: WorktreeCreateHookInput | WorktreeRemoveHookInput
): string {
  return input.hook_event_name === "WorktreeCreate"
    ? input.name
    : input.worktree_path;
}
```